**`leaveMeeting`, `endMeeting` and `lockMeeting` (Zoom Meeting SDK Web Client View)**

`ZoomMtg.leaveMeeting`, `ZoomMtg.endMeeting` and `ZoomMtg.lockMeeting` are the meeting control methods of the Zoom Meeting SDK Web Client View, called on its global `ZoomMtg` object. `leaveMeeting({})` leaves the meeting. `endMeeting({})` ends it and is available to the host only. `lockMeeting` locks the meeting when it receives `lock: true`.

```javascript
ZoomMtg.leaveMeeting({});
ZoomMtg.endMeeting({});
ZoomMtg.lockMeeting({ lock: true });
```